**From plugin load to first tool call: the life of a plugin's MCP server**

The Model Context Protocol (MCP) lets a Claude Code plugin expose an external service as tools. The mcp-integration skill, part of the plugin-dev plugin in the anthropics/claude-plugins-official repository, lays out the sequence that a bundled MCP server goes through.

1. **The plugin loads.** According to the skill, MCP servers start automatically when the plugin is enabled.
2. **The MCP configuration is parsed.**
3. **The server is reached.** A stdio server, which runs as a local child process, has its process started. For a server of type SSE, HTTP or WebSocket, a connection is established instead.
4. **Tools are discovered and registered.**
5. **The tools become available**, under names of the form `mcp__plugin_...__...`.

The skill says that the connection is in place before the first tool use. Its performance guidance describes this as lazy loading: servers connect on demand, not every server connects at startup, and the first use of a tool triggers the connection. Connection pooling is managed automatically. The same guidance advises batching similar requests where possible, so that one filtered query replaces a loop of single lookups.

One event does not happen automatically. When the MCP configuration is edited, Claude Code has to be restarted before the change takes effect.

The result of the sequence can be inspected at any point with the `/mcp` command in Claude Code. It lists every MCP server, those supplied by plugins included, and the skill relies on it both to confirm that a plugin's server appears and to see which tools are available.